A platform engineer sends all of her company's model traffic through an internal LLM gateway. Some teams reach Claude through Amazon Bedrock Mantle and others through Google Cloud's Agent Platform. She wants Claude Code to leave cloud sign-in to the gateway instead of authenticating by itself on every laptop.

Claude Code has one environment variable for each provider. `CLAUDE_CODE_SKIP_MANTLE_AUTH` skips AWS authentication for Amazon Bedrock Mantle. `CLAUDE_CODE_SKIP_VERTEX_AUTH` skips Google authentication for Google Cloud's Agent Platform. An LLM gateway is a typical reason to use either one.

The Mantle teams get the first variable and the Google Cloud teams get the second. Developers can set the variable in their shell before launching `claude`, which lasts for that terminal session, or put it under the `env` key in a `settings.json` file, which applies every time `claude` runs.